An operations engineer wants the sample spreadsheet agent to call tools from an outside server, and he wonders whether he must build a new confirmation screen for them. The assistant-ui × Claude Managed Agents quickstart suggests an MCP connector extension, and it needs no new approval UI.

The extension adds two things: an `mcp_servers` entry and an `mcp_toolset`. He edits `agents/spreadsheet-analyst.md` and publishes it with `ant apply --yes`, taking exact shapes from the `/claude-api` skill's `shared/managed-agents-*.md` docs.

The app already has an approval gate, the Allow/Deny prompt that appears on the `bash` card before a shell command runs. MCP tools default to `always_ask`, so calls to them trigger that same gate with no extra work.